**Still alive after an interrupt, dead after a quiet spell**

A file watcher started during a Claude Managed Agents session may go on working after you send `user.interrupt`, then disappear once the sandbox has had no calls for a few minutes. At no point does its activity hold the session at `running`. In a cloud environment with async tools enabled, that is the behavior to expect from any process that a `bash` call leaves in the background.